**Size and count limits for an included `SKILL.md`**

A `SKILL.md` that the root `REVIEW.md` includes for Claude Code's Code Review must be 30,000 bytes or less, frontmatter included. It also counts toward the general include limits: eight different files, and under 150,000 bytes for `REVIEW.md` and its included files combined. `REVIEW.md` can hold at most eight skill lines (lines of the form `@.claude/skills/<folder>/SKILL.md`), and a repeated line counts again toward those eight.